# Team style guide: shell scripts that use `ant`

These conventions apply to scripts that call the Claude API through the Anthropic CLI, `ant`.

**Keep long content in files.** Refer to a file as `@path` and the CLI inlines what it contains. This is available in bodies sent on stdin and in structured flag values, and scripts should use it in those two places.

**Do not set beta headers by hand.** A command under the `beta:` prefix already carries the appropriate `anthropic-beta` header. A line that adds the header manually is redundant and should be removed in review.

**State the cap on any listing that needs one.** List endpoints paginate automatically, so a script receives every result unless told otherwise. Write `--max-items N` to receive at most N. Reviewers should question a lone `--limit`, since it adjusts the server's page size while the total stays unbounded.

```sh
ant models list --max-items 5
```

**Script the occasional work.** Agents, environments, skills, vaults and files form the control plane, meaning they are touched at deploy time or ad hoc. Scripts in CI or run from a terminal may `list`, `retrieve` or `archive` them, and may add `--debug` while troubleshooting.

**Move the recurring work into the application.** If a script begins creating a session for each task, streaming events, sending events or responding to tool calls, it has crossed into the data plane, the dynamic side made up of sessions and events. That logic goes into application code using an Anthropic SDK, with `sessions.create()`, `events.stream()` and `events.send()`.